Yusuf, a grant-writing consultant, has refined a set of instructions that teaches Claude his method for drafting funding proposals. He wants strangers to find it in Claude's public directory, and he is looking for a way to submit just that one piece.

Instructions that teach Claude a workflow are a skill, and a skill can't be submitted to the directory on its own. Skills reach the directory inside a plugin, the package that developers build for people who use Claude.

Yusuf doesn't need to host a server to do this, because a plugin with only skills is complete. He packages his skill in a plugin and submits the plugin from the developer portal at claude.ai/directory/manage. Anyone on a paid Claude plan can submit, and on Team and Enterprise plans an Owner submits.